**A colleague says one solid sample chat is plenty for a Claude customer service bot. Is that the recommendation?**

It is well short of it. Anthropic's customer support agent guide for Claude says to add at least 4–5 sample "good" interactions, meaning written-out exchanges that show a customer message and the reply you want. Their purpose is to guide Claude's responses.

There is an order to the work as well. Write the static content first, which is the fixed company and product information, and add the samples after that. The guide's Python example for Acme Insurance, which runs on Claude Opus 5.6 (`claude-opus-5-6`), follows this sequence: three blocks of static information come first, and then an `EXAMPLES` string in `config.py` supplies five exchanges. Treat 4–5 as the minimum.